Jonas loads Claude settings changes into a warehouse table with true/false columns for old and new values. One night the job fails on a row whose value is `1970-01-01T00:00:00Z`, and he assumes it is a corrupt zero timestamp.

The value is valid. In the Claude Compliance API feed (`GET /v1/compliance/activities`), the `artifact_listed_by_default_since` entry of a `ClaudeOrganizationSettingsUpdated` activity holds date-time strings rather than booleans. It records the time from which artifacts shared across the organization are listed by default.

```json
{
  "type": "artifact_listed_by_default_since",
  "previous_value": null,
  "current_value": "1970-01-01T00:00:00Z"
}
```

Artifacts created before the `current_value` time are not listed by default, and 1970-01-01T00:00:00Z covers all of them. A null `previous_value` means no time had been set. Jonas branches on `type` and stores these values in nullable date-time columns.